`/write-query` is a skill that ships with the Data plugin for Claude Cowork. It does three things in order: it reads the warehouse model, writes the SQL, and answers the business question that prompted the request. Given a question such as why gross margin dropped in EMEA this quarter, `/write-query` works from the data model to produce both a query and an answer.